**Comparison: The Two Reasons Rogo Chose Claude**

Asked by Anthropic what drew the finance AI platform Rogo to Claude, Head of Product Strib Walker named two things. The models integrated across Rogo's platform were Claude Opus 4.7 and Claude Sonnet 4.6, and Walker did not assign either strength to one of them in particular.

| | Long-context reasoning | Artifact creation |
|---|---|---|
| What it covers | Reasoning over the documents that finance lives in | Generating finished outputs |
| Materials or formats | Data rooms, multi-year filing sets, transcript archives, internal research libraries | PowerPoint and Excel |
| Why it matters, per Walker | Diligence and deep research demand effective reasoning over a fully utilized context window | These are the primary formats of real-world financial analysis and reporting |
| Place in the decision | Named first | Most directly tipped the decision |

On the second reason, Walker cited Rogo's most recent benchmarks, which focused specifically on artifact generation in PowerPoint and Excel. He said Claude showed strong improvements in PowerPoint generation.

Artifact quality was also one of Rogo's three components of success, stated as production-grade quality on artifact generation as graded by Rogo's finance evaluators. The other two were measurable improvement on internal finance benchmarks and a deployment that met customers' security, privacy, and compliance bar at the speed they expect.

Both strengths came up again in Rogo's plans. Walker said the company was extending Felix, its agent orchestrator, and the broader platform past material creation to cover a deal from origination through execution. Long-context reasoning and artifact generation were, he said, a part of what makes that possible, and he expected Rogo's workflows to grow longer and more complex.